**Q: Plugin stopped loading in Claude Code. The error ends with "is disabled — enable it or remove the dependency" and mentions something@inline. What's "inline"?**

An identifier shaped like `<name>@inline` points to the copy of a plugin that you loaded from disk with the `--plugin-dir` flag. Your plugin declares that plugin as a dependency, the local copy was what satisfied it, and that copy has been disabled. Claude Code therefore disabled your plugin at the next plugin load and reported the error ending `is disabled — enable it or remove the dependency`.

As the message says, enable the local copy or remove the dependency entry. This will happen again whenever the local copy is disabled, until you install the dependency from its marketplace.